**curl trusts the gateway's certificate but Claude Code doesn't**

Behind a corporate proxy that inspects TLS traffic, `curl` may connect to your organization's LLM gateway without complaint while Claude Code stops with `Self-signed certificate detected` or `SSL certificate verification failed`. The two programs aren't relying on the same certificate authority: the one `curl` accepts is not trusted by Claude Code's runtime. Give Claude Code the location of the CA bundle through the environment variable `NODE_EXTRA_CA_CERTS`. In PowerShell:

```powershell
$env:NODE_EXTRA_CA_CERTS = "C:\path\to\ca-bundle.pem"
```